A team that maintains many prompts for the Claude API has to decide what to call each block of content and how to show that some blocks belong inside others. The label should describe the content and stay the same from one prompt to the next. Where a parent-and-child relationship exists naturally, the markup should reflect it, as when each `<document index="n">` sits within `<documents>`. For current Claude models, Claude 4.6 and later and Claude Haiku 4.5 among them, these are the XML tag best practices: consistent, descriptive names and nested tags.